`ProxiesTypes`, once importable from `anthropic`, and `ProxiesDict`, once importable from `anthropic._types`, were proxy type re-exports that the `anthropic` Python SDK dropped in version 1.x. Code that used them takes `httpx2.Proxy` from `httpx2`, the maintained `httpx` fork behind 1.x, or simply uses a proxy URL string.

```python
from anthropic import Anthropic, DefaultHttpxClient

client = Anthropic(
    http_client=DefaultHttpxClient(proxy="http://proxy.example"),
)
```